`/claude-api` followed by a plain-language instruction puts Claude to work on a Claude Sonnet 5.6 migration. This instruction produces a list of breakages and tells Claude to leave the files alone:

```text
/claude-api list what breaks moving to claude-sonnet-5-6. Don’t edit code.
```

This one asks Claude to carry out the migration on an existing project:

```text
/claude-api migrate this project to claude-sonnet-5-6
```